Server logs vary wildly in size, and an incident triage tool sends each one to a Haiku model with several follow-up questions. Its developer wants to know what rereading a log will cost.

Prompt caching bills those rereads as cache hits. Claude Haiku 5.5 has two price tiers divided at a prompt length of 100,000 tokens, and cache reads and writes count toward that length. Claude Haiku 4.5 has a single set of prices. Per million tokens (MTok):

| Model | 5-minute write | 1-hour write | Cache hit |
| --- | --- | --- | --- |
| Claude Haiku 5.5, up to 100,000 tokens | $0.125 | $0.20 | $0.01 |
| Claude Haiku 5.5, over 100,000 tokens | $0.625 | $1 | $0.05 |
| Claude Haiku 4.5 | $1.25 | $2 | $0.10 |

Haiku 4.5 also charges $1 for base input and $5 for output. On Haiku 5.5, a log that pushes the prompt past the threshold makes each hit five times as expensive.